Priya runs a small law office in Australia and already drafts and reviews documents with Claude. She wants to run the property and legal checks for her matters in the same place, and she wonders whether a search service connects to Claude at all.

The Claude marketplace lists one: InfoTrack, a plugin described in a single line as "Australian legal, property and compliance searches." Its listing is at claude.com/marketplace/plugins/infotrack. To install it, Priya opens that page and uses the "Add to Claude" link, which opens in a new tab. The listing also names the plugin's tools, which cover organisation and individual lookups, bankruptcy searches, contract preparation and contract review.